Priya is building an internal chat tool for a small design studio. A colleague clicks "Allow" on the Zoom consent screen, and then her server's request for a token fails with "Invalid redirect". The address in her code looks nearly the same as the one she registered.

Nearly the same is the problem. The Team Chat OAuth troubleshooting guide in the Zoom plugin, a partner-built Claude plugin in Anthropic's knowledge-work-plugins repository, covers this error. The redirect URL, the address Zoom sends the user back to after approval, must match exactly between two places: the token exchange request and the app's configuration in the Zoom Marketplace.

To fix it, Priya opens her app's Marketplace settings, reads the configured redirect URL, and compares it with the value her server sends during the token exchange. She changes one of them until the two are identical, then runs the flow again.